A model reviewer is tired of tracing long conditional formulas repeated in every projection row just to see which scenario is active. The dcf-model skill in Anthropic's financial-services GitHub repository tells Claude not to scatter nested IF formulas through a discounted cash flow model. It calls for a consolidation column, which uses INDEX or OFFSET to pull values from the chosen scenario block. The recommended pattern is:

```
=INDEX(B10:D10, 1, $B$6)
```

`B10:D10` holds the Bear, Base and Bull values, `1` is the row offset, and `$B$6` is the case selector cell (1, 2 or 3). All projections then reference the consolidation column. Year 1 revenue is:

```
=D29*(1+$E$10)
```

Here `$E$10` is the consolidation column's Year 1 growth value. The skill's reason is that this centralizes scenario logic, making the model easier to audit and maintain.